# Lab notebook: shortening a nightly job on the Claude API

**Goal.** Reduce the wall-clock time of a nightly summarization job at production's concurrency.

**Entry 1: what stays put.** The system prompt carries a header naming another team as its owner, and the model is pinned by contract. Both look owned or pinned, so the default is to leave them as they are. I listed the two alongside my first proposed change, so the job's owner can see what was excluded.

**Entry 2: pricing the experiment.** The job logs a `usage` object for each call, which gave me token counts; without logs I would have worked them out from the code. I priced those counts using the Claude API pricing page fetched today and marked the total "estimated", which is enough for a first answer.

**Entry 3: approval.** Three candidates need three timed runs, each with today's setup beside the change. I asked for one budget covering all three, not a yes per run. The budget covers every run inside it and nothing beyond it.

**Entry 4: the quality bar.** One candidate, lower effort, can alter the answers, so the bar had to be fixed before judging it on the project's eval (its quality test). Left unanswered, the bar would be no worse than today, within run-to-run noise. The owner allowed a drop but gave no number, so the floor is the eval's passing score. A number from her would have replaced it.

**Entry 5: outcome.** Lower effort finished sooner and scored below today's setup but above the floor, so it is reported with its score and time beside today's. Another candidate's difference fell inside the noise and is recorded as "can't tell".